**Getting a 400 when I try to validate my `wag` credential with the OAuth credential validation endpoint. Is my credential broken?**

The `400` is expected and doesn't tell you whether the credential works. The Claude Managed Agents validation endpoint for OAuth credentials can't test a `wag` credential, the type used for workload authorization grants (beta) on self-hosted servers, so it returns that error.

Test through sessions instead. Begin with a session that has only the vault holding the `wag` credential, ask for an MCP tool, and look for an `agent.mcp_tool_result` event with the tool's answer. Follow with the no-vault, unknown-agent and forbidden-scope tests before agents depend on the grant.